Earlier versions of a plugin that a user uploaded to Claude Desktop on third-party (3P) can stay on the device: version 20.10192.0 or later retains as many as 20 of them per uploaded plugin. They share a folder with the user-installed and org-provisioned plugins. That folder appears once the first plugin is installed, at `local-agent-mode-sessions/.../cowork_plugins/` in the application-data directory.